Senior dealmakers often identify analyses that would be valuable but cost too much under tight deadlines, since the size of a transaction often doesn't justify putting more associates on the deal. Making that previously cost-prohibitive work economical to do, across different project and deal types, is what Anthropic's customer case study credited to Crunched running on Claude Opus 4.5. Crunched is an AI Excel analyst for finance and consulting power users.